Midway through a deployment, Grace, a DevOps engineer at a logistics firm, is asked to supply the key that a new event listener uses for its hashing. She doesn't know where the value comes from or what to call it in the server's environment.

In the webhook server example of the Zoom plugin, in Anthropic's knowledge-work-plugins repository, that key is the Zoom webhook secret token. It is found on the Zoom app's Feature page. The server reads it from the environment variable `ZOOM_WEBHOOK_SECRET` and stores it in a constant named `WEBHOOK_SECRET_TOKEN`:

```javascript
// Zoom webhook secret token (from your app's Feature page)
const WEBHOOK_SECRET_TOKEN = process.env.ZOOM_WEBHOOK_SECRET;
```

Grace copies the token from the Feature page and sets `ZOOM_WEBHOOK_SECRET` to it. The example then uses the constant as the HMAC-SHA256 key both for answering Zoom's URL validation request and for verifying request signatures.